Helen, who owns the Team organization at a publishing house, sees an editor's desktop app open a web page while Claude works on a task. She never set that up, and she wants to know where the switch is in case she decides against it.

This is the built-in browser in Claude Cowork, a browser that is part of the Claude Desktop app. It is controlled from Organization settings > Capabilities (claude.ai/admin-settings/capabilities). On Team plans it is on by default, and Team owners can turn it off anytime. On Enterprise plans it is also on by default unless it has been turned off. Organizations that have enabled HIPAA are the exception, since there it stays off until an Owner turns it on. If Helen turns it off, users can't open the built-in browser and Claude can't use it.